The Superclock connector is one of the components included in the Superclock plugin for Claude, the marketplace plugin that sets real alarms on a person's iPhone from a conversation. It shares its name with the plugin, and its marketplace entry says that it "Connects to mcp.superclock.app". The connector is listed alongside the plugin's three skills under "What's included".